A 400 from the Claude API just after an assistant turn paused on a server-tool result may come from announcing a tool too early. At that position a system message containing only text goes through, while one that changes the tool set is rejected. Resume the paused turn before sending the change. The valid slot is after a user message, and a `tool_result` turn counts as one. This applies to tool-change blocks like `tool_addition` in `role: "system"` messages, under beta `mid-conversation-tool-changes-2026-07-01`.